**Looking for records of Anthropic's access to Claude Science content**

An administrator who wants to know how Anthropic's access to retained Claude Science content is tracked should look to the Data Processing Addendum, which describes restricted, logged access for human review. One thing not to rely on is Access Transparency: the Claude apps, Claude Science among them, are outside the scope of its records. Access to the standalone desktop app ended December 16, 2026, and January 8, 2027 for Enterprise organizations.